**Minutes of a planning meeting: adding "show your reasoning" to a trip-budget assistant**

*Item 1: what to build.* The product lead of this hypothetical team wants travelers to see why the assistant prefers one itinerary over another. The group chose streaming thinking summaries, a Claude feature made for showing people how Claude arrived at its answer. A summary of the thinking appears on screen as it arrives, and the answer follows.

*Item 2: where it can run.* Infrastructure has not picked a host. The feature does not narrow the choice, because it is stable on seven platforms: Microsoft Foundry, the Claude API, Claude Platform on AWS, Amazon Bedrock, Amazon Bedrock (bedrock-runtime), Claude Models on Google Cloud (Google managed) and Claude Models on Google Cloud (Anthropic managed).

*Item 3: candidate models.* One engineer asked whether Fable or Mythos models could be evaluated. Both families are supported. The Fable IDs are `claude-fable-5`, `claude-fable-5-1` and `claude-fable-5-2`. The Mythos IDs are `claude-mythos-preview`, `claude-mythos-5`, `claude-mythos-5-1` and `claude-mythos-5-2`.

*Item 4: a timing concern.* The designer's mockup assumes that summary text flows during reasoning. That assumption fails for `claude-opus-5-6` and `claude-sonnet-5-6`, which are also on the shortlist. Claude Opus 5.6 and Claude Sonnet 5.6 send the summary only after reasoning has ended, so a traveler would first face a pause. Thinking titles can show status during that wait.

*Actions.*
- Design adds a second mockup with thinking titles for Claude Opus 5.6 and Claude Sonnet 5.6.
- Engineering confirms which shortlisted models the preferred platform offers.
- Product places the summary above the answer, matching the order of arrival.